**Local session (Claude Code)**

A local session is a Claude Code session in your terminal, in your IDE, or in the Desktop app with **Local** selected. It is the counterpart of a cloud session, which runs on cloud infrastructure instead of your machine. To reach a local session from another device, use Remote Control.